How do you add another AWS account or Google Cloud project when no more can be linked to the organization that holds your Claude user profiles? Contact your Anthropic account team. User profiles represent end customers, and on Amazon Bedrock and Claude Models on Google Cloud (Google managed) every account or project that sends their IDs must be linked first. The ceiling on how many you can link is enforced by the Verification Portal.